**How do I confirm from the audit trail that an environment key was actually revoked?**

Look for an `environment_token_revoked` activity in the Compliance API feed, `GET /v1/compliance/activities`. It records that an environment access token, known in the Claude Console as an environment key, was revoked. `environment_id` is the tagged ID of the environment the token granted access to, and `token_id` is the tagged ID of the revoked token.

The generation event, `environment_token_minted`, carries the same two fields, so you can pair the records on `token_id`. That pairing helps if you know the key only by name, because `token_name` is an optional field on the minted activity and is not listed on the revoked one.